An evaluation harness that sends one request body to several models can see mixed results: success from Claude Opus 4.7 and Claude Opus 4.8, HTTP 400 from Claude Fable 5.2, 5.1 and 5. An explicit instruction to turn thinking off explains that split on the Claude API. The two Opus versions allow it, and the Fable versions reject it. For Fable calls the harness should send no `thinking` parameter at all. The setting responsible is `thinking: {type: "disabled"}`.